**How to add LunarCrush to Claude and recognize its tools**

LunarCrush is a Claude marketplace plugin that brings real-time social media data into searches. These steps cover finding it, installing it and checking what it offers.

1. Open the listing at `https://claude.com/marketplace/plugins/lunarcrush`.
2. Read the description to confirm that your subject is in scope. The listing says that LunarCrush's AI-data platform supplies comprehensive social analytics and market intelligence on companies, brands, stocks, and cryptocurrencies.
3. Select "Add to Claude". This link is how the plugin is installed, and it opens in a new tab.
4. Review the tool list so that you know the names the plugin uses.

The listing shows eleven tools, in this order:

1. `List`
2. `Cryptocurrencies`
3. `Stocks`
4. `Topic`
5. `Creator`
6. `Post`
7. `Topic_Time_Series`
8. `Topic_Posts`
9. `Search`
10. `Fetch`
11. `Authentication`

A few patterns make the names easier to remember. Three of them begin with the word "Topic": `Topic`, `Topic_Time_Series` and `Topic_Posts`. Those last two are the only names written with underscores, and the other nine are single words. `Cryptocurrencies` and `Stocks` share their names with two of the four subject areas in the description. Companies and brands, the other two subject areas, have no tool named after them in the list. Note also that `Post` (singular) and `Topic_Posts` are separate entries.